**After the diagrams move from a folder to a website**

A Python tool once read PNG diagrams from disk, encoded them, and sent them to the Claude API, which is the base64 source pattern suited to local files. Later the diagrams were published at addresses like `https://example.com/image.png`. Now the file handling and encoding can be dropped, because the address by itself is enough. The form that accepts just an address is the URL source:

```python
response = client.messages.create(
    model="claude-opus-5-6",
    max_tokens=16000,
    messages=[{"role": "user", "content": [
        {"type": "image", "source": {"type": "url", "url": "https://example.com/image.png"}},
        {"type": "text", "text": "Describe this image"}
    ]}]
)
```